The histogram pattern in the data-visualization skill, part of the Data Analyst plugin in Anthropic's anthropics/knowledge-work-plugins repository, plots `df['value']` in 30 bins with white edges and `alpha=0.8`, using the first color of the skill's `PALETTE_CATEGORICAL` list. Dashed vertical lines mark the mean in red and the median in green, and the legend shows both values.

```python
ax.hist(df['value'], bins=30, color=PALETTE_CATEGORICAL[0], edgecolor='white', alpha=0.8)

mean_val = df['value'].mean()
median_val = df['value'].median()
ax.axvline(mean_val, color='red', linestyle='--', linewidth=1.5, label=f'Mean: {mean_val:,.1f}')
ax.axvline(median_val, color='green', linestyle='--', linewidth=1.5, label=f'Median: {median_val:,.1f}')
ax.legend()
```